**A permanent Claude Code model on Linux with bash**

Having every new Claude Code terminal session use Fable 5.2 on a Linux machine running bash takes a one-line addition to the shell config. The line exports the model ID through the `ANTHROPIC_MODEL` environment variable, and sourcing the file applies it. Any other supported model ID can go in place of `claude-fable-5-2`.

```bash
echo 'export ANTHROPIC_MODEL="claude-fable-5-2"' >> ~/.bashrc
source ~/.bashrc
```

The remaining steps are to shut the terminal entirely, reopen it and run `claude`.